**Can Anthropic purge the tool outputs that my self-hosted Claude Managed Agents worker saved to disk?**

No. With self-hosted sandboxes in Managed Agents (beta), conversation content and tool outputs pass through your worker and remain in your environment. After that content is delivered, Anthropic has no visibility into what the worker does with it, and it falls outside Anthropic's data lifecycle controls.

Retaining, redacting or deleting the data is your responsibility, under your own policies. In practice, find out where your worker and sandbox write session content, such as log files, and decide how long each location keeps it.

Session transcripts are a separate matter: sessions are stateful resources, and their transcripts persist until you delete them.